**Q: Which lines end up on the historical P&L in the initiating-coverage workflow, and what happens if the company never reports EBITDA?**

If EBITDA is not disclosed, Claude is told to calculate it as EBIT plus D&A (depreciation and amortization). That rule applies to the "Historical Income Statement" sheet built in Task 2 of the initiating-coverage skill, from Anthropic's anthropics/financial-services repository. The sheet covers revenue (total, and by segment if disclosed), cost of revenue, gross profit, and operating expenses broken out into R&D, Sales & Marketing and G&A. It continues with EBITDA, EBIT (operating income), interest expense or income, other income or expense, pre-tax income, income tax and the tax rate, and net income. It ends with EPS and shares outstanding, each shown basic and diluted.